**Handling unparseable answers from an MCP client**

When a client sends back answers to a server's input requests, the server SHOULD check them as it would any received request: the data must be a valid `inputResponses` object whose contents parse. If the JSON is malformed, the schema is invalid, or an internal server error blocks processing, the problem counts as a protocol error. The server should report it with a suitable code and message in a `JSONRPCErrorResponse`. This guidance comes from Model Context Protocol SEP-2322, Multi Round-Trip Requests (created 2026-02-03), preserved in Final status as a historical record.